**Do I have to wait for Claude's whole reply before showing anything to users?**

*My app displays a spinner until the full answer lands, and people complain that it feels sluggish.*

You don't have to wait. The Claude API supports streaming, a feature that lets the model begin sending its response before the full output is complete. Users see the output in real time, which can significantly improve how responsive the application feels.

With streaming enabled, your code handles output as it arrives, so it can update the user interface or carry out other tasks in parallel. A useful metric here is time to first token (TTFT), the time from sending the prompt until the model generates the first token of its response.